"The path to an AI-native SDLC: where and how to start" is an Anthropic piece listed under Coding on the Claude Resources page. SDLC stands for software development life cycle. The piece covers the prerequisites for getting started and then three steps. The first is to agree on targets, the second is to find the biggest bottleneck, and the third is to fix that bottleneck with one team.